After a connection is established, streaming from a Zoom Video SDK session follows exactly the same Zoom Realtime Media Streams (RTMS) protocol as streaming from a meeting. The credentials differ, however: an OAuth Client ID and Secret are not what this product uses, and an SDK Key and Secret from a Video SDK App are needed in their place. Both statements come from zoom-rtms, the RTMS reference skill in the partner-built Zoom plugin of the anthropics/knowledge-work-plugins repository.